**What does the network team need to open for Git?** Our self-hosted Claude Managed Agents server sits behind an egress proxy, and I told them no new rule was required because `HTTPS_PROXY` is set.

You'll need to revise that. Git traffic doesn't use `HTTPS_PROXY`. The self-hosted server, which relays Git traffic for its sessions, makes a direct connection to the Git host, and your network has to allow it. Ask the team to permit that connection from the server to each Git host you use. This network rule is separate from listing the host under `git.allowed_hostnames` in the settings file, and you need both.